**How to register an iOS or macOS app for App Attest**

App Attest lets genuine installations of an Apple app call the Claude API from the device with no embedded API key. To turn it on, you create an *app integration*, the Claude Console record that ties your app to a workspace for billing.

Have two things ready first: your Apple Developer Team ID, and the admin role in your Claude Console organization.

1. Open your Xcode project, select the app target, and add the **App Attest** capability under **Signing & Capabilities**.
2. In the Claude Console, visit `platform.claude.com/keys/app-integrations` and click **Create app integration**.
3. Type a name and pick the workspace to bill from the **Workspace** dropdown menu. Choose carefully, because an integration belongs to a single workspace and cannot be moved afterward. Also confirm that Anthropic Human Review is not turned off in that workspace, since App Attest doesn't work where it is.
4. Fill in the Team ID and at least one bundle ID. An integration accepts up to 32. Click **Create app integration** to finish.
5. Go to the new integration's **Overview** tab and copy the client ID, which looks like `clid_...`.
6. Pass that value to `.appAttest(clientID:)` in your Swift code. This configuration is part of the Claude for Foundation Models package, which is in beta and requires the OS 27 betas.

Test the result on real hardware. The Simulator cannot perform App Attest, and neither can hardware that lacks a Secure Enclave. For work in the Simulator, authenticate with an API key.